**The `platform-efs-attestation-2026-11-05` beta**

`platform-efs-attestation-2026-11-05` is the beta that a platform passes in `betas` when it creates a user profile for an Enterprise Frontier Safeguards (EFS) end customer on Amazon Bedrock. The same Python SDK call attests, through `policy_attestations`, that the end customer is on Anthropic's eligibility list, identified by its `elst_` ID. The new profile's ID starts with `uprof_`.

```python
import anthropic

client = anthropic.Anthropic()

profile = client.beta.user_profiles.create(
    name="Example Co",
    policy_attestations={
        "efs_edc_20261119": {
            "type": "list",
            "eligibility_list_id": "elst_011CZkZEw1jJdr7oATSiWoB2",
        },
    },
    betas=["platform-efs-attestation-2026-11-05"],
)

print(profile.id)
```